**`Monitor` and permission rules**

`Monitor`, the built-in Claude Code tool in the TypeScript Agent SDK that runs a background source and delivers its events to Claude, follows the same permission rules as the `Bash` tool whenever it runs a `command`. A script started this way, emitting one event per stdout line, is subject to the rules that govern shell commands run through `Bash`. This statement covers the `command` source specifically, not the `ws` WebSocket source.